**The `stream` parameter and `messages.stream()`**

`stream` is an optional boolean in the beta Messages API. Setting it to `true` streams the response incrementally using server-sent events, and the SDKs then return a raw event stream. In the TypeScript, Python and Ruby SDKs, the recommended way to stream is `messages.stream()`. That method sets `stream` for you and accumulates the events into the final message.

```json
"stream": true
```